After approving edits to a deal, the manager of a translation agency wants to know how they will appear in HubSpot and how she can confirm what was done. The crm-autopilot skill in Anthropic's Small Business plugin shows this at the end of its made-up cleanup example. The Apr 18 email is logged as an email activity. The Apr 20 calendar meeting is logged as a call activity with its attendees: Sarah, Ben and the newly created contact Maria.

A closing report then lists each change written: the logged activities, the updated next step and the created contact. It also notes what stayed the same, namely the close date left unchanged at the user's request and the deal stage that was only flagged. The report ends with a HubSpot reference to the deal, shown as "[HubSpot: Acme Q2 Expansion]".